Reviewing a Managed Agents (beta) configuration, a developer may find `{type: "xhigh"}` in one agent's model settings and the bare word `"xhigh"` in another's. Both are valid, and both name the level that sits between `high` and `max` in a list that also holds `low` and `medium`. The field they fill is `effort`, a key of the `model` object, which takes either a level string or the object form.

```typescript
// TypeScript: `model` for client.beta.agents.create
const model = { id: "claude-opus-5-6", effort: { type: "xhigh" } };
```